Users of an architecture firm's building-simulation assistant complain that once a lengthy calculation starts, their follow-up notes seem to go unread until it finishes. In Claude Managed Agents, the session option for this is `async_tools`. Setting it to `{type: "enabled"}` lets the agent keep working and read messages while its tool calls run, and it is recommended for new sessions.

```ts
// TypeScript SDK
const session = await client.beta.sessions.create({
  agent: agent.id,
  environment_id: environmentId,
  async_tools: { type: "enabled" },
});
```

Three conditions apply. The option is off when omitted, so it has to be requested explicitly. It is create-only, meaning the firm's existing sessions cannot be switched over and new ones must be started. It also changes how the client answers tool calls, so the developer should review that part of the client code before turning it on.